While reading traffic logs, a QA engineer named Amara notices that two Model Context Protocol (MCP) servers react differently to the same kind of tracked request. One sends an extra message, and the other only replies with its result. She wonders whether the quiet one is faulty.

Under SEP-1686, the proposal created 2025-10-20 that introduced MCP tasks (requests whose status and results can be queried by task ID), both behaviors were correct. A server that supports tasks sends `notifications/tasks/created`, which lets the client begin polling for results. A server without task support sends no such notification, and the client uses the original request's response.

If both servers follow that design, Amara has no bug to file. Because SEP-1686 preserves the design as accepted and omits later protocol changes, her test expectations should come from the current MCP specification.